A help desk tool at an engineering firm gets a ticket: an employee took a Claude course, yet the company's training report has no trace of it. The developer needs to know which account gets credit.

The Admin API lists the Claude Academy enrollments of current members that count toward the organization. Whichever of two events came first determines where an enrollment counts:

- If the member enrolled on Claude Academy, it counts toward the organization or personal account that they were signed in to then.
- If the member brought the course over from Skilljar, the former course site, it counts toward the organization or personal account that they were signed in to when they first brought courses over.

When any of those Skilljar courses counts toward the organization, courses arriving from Skilljar later can too. The ticket's first question is which event came first, and under which sign-in.